To make sure a tool is available to Claude only in the Slack channels where it was reviewed, a healthcare organization attaches access channel by channel rather than across the board. Anything placed on the **Slack** page of the Claude Tag admin settings takes effect in all channels of all connected workspaces, so that page is the wrong place for it. The recommended approach for Claude Tag, Anthropic's Claude app for Slack channels, is to group connectors inside a bundle and assign that bundle to just the approved channels that require it.